`createRenderer()` is the Zoom Meeting SDK for Windows function that produces an `IZoomSDKRenderer`, the object through which an app subscribes to raw frames. For screen shares, the renderer starts receiving with `subscribe(userId, RAW_DATA_TYPE_SHARE)` and stops with `unSubscribe()`. In the example from the partner-built Zoom plugin in Anthropic's knowledge-work-plugins repository, the function is given the address of an `IZoomSDKRenderer*` and the app's renderer delegate, the class that receives frame callbacks:

```cpp
err = createRenderer(&g_shareRenderer, g_shareDelegate);
```